One of Ravi's clients runs on Microsoft Foundry and another on Google Cloud with the Google-managed endpoint. As a freelance consultant, he dreads maintaining two payload builders for the same Claude assistant.

Most of the Claude Messages API body can be shared. Anthropic's examples for both platforms, each calling `claude-opus-5-5`, contain the same fields: `max_tokens`, `messages`, `stream`, a `system` array of text blocks, `thinking` and a `tools` array.

```json
{
  "max_tokens": 1024,
  "messages": [{"content": "Hello, world", "role": "user"}],
  "stream": false,
  "system": [{"text": "Today's date is 2024-06-01.", "type": "text"}],
  "thinking": {"type": "adaptive"},
  "tools": [
    {
      "input_schema": {
        "type": "object",
        "properties": {
          "location": {"description": "The city and state, e.g. San Francisco, CA", "type": "string"}
        },
        "required": ["location"]
      },
      "name": "name"
    }
  ]
}
```

Ravi builds this once and adds one field per platform: `"model": "claude-opus-5-5"` for Foundry, or `"anthropic_version": "2026-10-21"` for Google managed, where the model is in the URL.